Traceability to source, separation by team, and access by invite or domain are the three controls Prophecy names for keeping business-built data work governed. Data teams and IT are the readers the company has in mind when it lists them. The controls are part of its description of Prophecy DataGPT, its plugin for Claude.